**Q: I just started using Claude this week and honestly don't know where to begin with plugins or hooking up my work tools. Is there some kind of guided setup?**

Yes, use `/setup-claude`. It's meant for people who are new to Claude, and it walks you through setting up your first plugin and connectors.

A plugin is a single package holding the skills and connectors for a role, and Anthropic publishes pre-built ones for roles like Sales, Finance, Legal, and Marketing. Connectors are what link Claude to the tools you work in. Keep in mind that the skills in a pre-built plugin start out as generic templates. After `/setup-claude` gets your first plugin in place, you can customize it with your team's tools, standards, and reference material.